Hikers using a trail-planning app on Claude Fable 5.1 upload their own packing rules, while the app also pulls in condition reports posted by strangers and notes saved from earlier chats. The developer is moving all of it out of the system prompt, because re-rendering that prompt invalidates preserved thinking (the Claude API's replay of `thinking` blocks, which requires the earlier conversation to be unchanged). Pasting everything into a user message looks simplest.

Placement depends on what the hiker expects Claude to trust. The packing rules are a file the hiker wants followed, so a user message is fine. The strangers' reports, and any stored memory the hiker wouldn't expect Claude to trust, must reach Claude only inside a `tool_result` block. This covers the very first version as well as updates, so such content never goes into the opening message either.